A collaborator overseas sends a bioinformatician a single file ending in `.h5mu` and says that it holds both the RNA and the surface protein measurements for their cells. The bioinformatician wants the two parts as separate objects.

That extension belongs to the MuData format. For CITE-seq data (RNA plus surface proteins) stored this way, the totalVI reference in the scvi-tools skill of Anthropic's Bio-Research plugin loads the file with `md.read_h5mu()`, where `md` is the `mudata` package, and then copies out each modality by its key, `'rna'` and `'protein'`:

```python
import mudata as md

mdata = md.read_h5mu("cite_seq.h5mu")

adata_rna = mdata['rna'].copy()
adata_protein = mdata['protein'].copy()
```

The resulting `adata_rna` and `adata_protein` have the same names as the objects produced when the reference loads 10x Genomics Cell Ranger output, so both routes lead into the same step of combining them for totalVI.